**`alwaysLoad` and server types**

The `alwaysLoad` field in a Claude Code MCP server configuration is available on all server types. It controls whether the server's tools load into context upfront or wait behind tool search, which discovers MCP tools on demand. An entry with `"type": "http"` can carry the field, and so can an entry for any other type of MCP server.